Suppose a web page should open a new Claude Code session in the Claude mobile app (iOS or Android) with the request "Fix the failing test" already typed, the anthropics/claude-code repository selected and the main branch chosen. The text goes in `q`, the repository in `repo` and the branch in `branch`, each value URL-encoded. The pre-selection of the repository applies only when it is in the person's connected GitHub account, and Claude Code access is required. The finished link is:

```
claude://code/new?q=Fix%20the%20failing%20test&repo=anthropics%2Fclaude-code&branch=main
```